**`runner._params["messages"]` as a compaction detector**

`runner._params["messages"]` holds the current conversation of an Anthropic Python SDK tool runner created by `client.beta.messages.tool_runner` with `compaction_control` enabled. The Claude Cookbook tutorial of November 24, 2025 compares its length between turns. A decrease means that compaction, the replacement of history by a summary, has occurred, and the summary text is read from the last content block of the last message.

```python
prev_msg_count = 0
for message in runner:
    messages_list = list(runner._params["messages"])
    curr_msg_count = len(messages_list)
    if curr_msg_count < prev_msg_count:
        print(messages_list[-1]["content"][-1].text)
    prev_msg_count = curr_msg_count
```